**What's the CLI's version of `limit` for session events?**

*I know the event listing for Claude Managed Agents takes `types`, `order` and `limit`. Are the names identical in every client? I switch between the CLI, curl and Go.*

No, the spelling changes by client in the Managed Agents beta. The CLI differs most: `limit` becomes `--max-items`, and the type filter is singular.

| Base name | CLI | C# and Go |
| --- | --- | --- |
| `types` | `--type` | `Types` |
| `order` | `--order` | `Order` |
| `limit` | `--max-items` | `Limit` |

With curl, write the type filter with brackets, as `types[]`. For example, the CLI flags that return a session's newest idle event are:

```
--type session.status_idle --order desc --max-items 1
```